**Q: Compiler can't resolve `FileUploadParams` or `FileMetadata`. Anthropic C# SDK. What am I missing?**

Most likely the import for the Files API types. Both classes belong to the namespace `Anthropic.Models.Files`. The operations themselves, such as upload and download, hang off the `Files` property of the client, `client.Files`.

```csharp
using System.IO;
using Anthropic;
using Anthropic.Core;
using Anthropic.Models.Files;

AnthropicClient client = new();

FileMetadata meta = await client.Files.Upload(new FileUploadParams
{
    File = new BinaryContent
    {
        Stream = File.OpenRead("doc.pdf"),
        FileName = "doc.pdf",
        ContentType = new("application/pdf"),
    },
});
```

`FileUploadParams` describes what you send, and `FileMetadata` is what the upload returns. Confirm the package version too: using `client.Files` with no beta header, now that the Claude Files API is out of beta, requires SDK 12.41.0 or later.